`agent.custom_tool_use` is the event that signals a presentation tool call when the anthropics/commerce-agents merchant agent runs on Managed Agents. The business's portal validates the payload against `merchant_agent/tools/presentation.py`, then fills in metric values, alert records and the change diff by id from its own systems, with `merchant_agent/enrichment.py` as the reference join. It renders the result and replies with a `user.custom_tool_result`. The session waits until each call has a reply, and `present_suggestions` is no exception. Assistant text arrives separately as `agent.message` and is rendered as chat.